The Zoho Show plugin for Claude, which the Claude marketplace lists for creating, editing and managing presentation decks, has three presentation data tools. Each name starts with `createSdkPresentationData` and closes with BatchUpdate, Update or Validate. The listing gives them in this order:

```
createSdkPresentationDataBatchUpdate
createSdkPresentationDataUpdate
createSdkPresentationDataValidate
```